AJ Yawn, Partner in Charge for Product and Innovation at the accounting firm Armanino, led the firm's AI initiative at the time of Anthropic's case study on its use of Claude. He described the goal this way: "We want to lead the industry on adopting AI for critical accounting workflows." His team of software engineers was building a platform intended to give AI capabilities to everyone at Armanino, from auditors to consultants.